**Q: I'm drafting an MCP proposal that swaps an old feature for a new one. I assumed the replacement has to ship a whole revision earlier so it's battle-tested before I can deprecate the old thing. Correct?**

A separate earlier revision is not required for that purpose. Under SEP-2596, the Model Context Protocol feature lifecycle policy created 2026-04-17, a deprecation takes effect only when the specification revision that contains it is released. If your replacement is introduced in that same revision, it gets proven over the twelve-month minimum deprecation window itself, while the old feature remains in the Deprecated state. There is still a check at the end: before removing the old feature, the Core Maintainers MUST confirm that the migration target named in the deprecation SEP is still Active.